A recruiting platform scores résumés against a long hiring rubric using Claude Opus 4.5. The rubric is identical in every call, and half the scoring happens in a nightly sweep that no one waits for. The developer is paying the base rate of $5 input and $25 output per million tokens on all of it.

Two discounts apply to this model. The Batch API cuts 50% from both input and output, which suits the nightly sweep. Prompt caching suits the repeated rubric: reading from the cache costs $0.50 / MTok, a tenth of the $5 base input price on Claude Opus 4.5.

Putting the rubric into the cache carries a premium over base input. A 5-minute cache write is $6.25 / MTok and a 1-hour cache write is $10 / MTok, so the saving comes from later reads.